**My `--permission-prompt-tool` handler returns plain allow JSON as text, yet Claude Code still calls the result invalid. I never added anything else. What's sneaking in?**

Check for `structuredContent`. Your MCP SDK may add it on its own, and a tool passed to Claude Code's `--permission-prompt-tool` must return none. How you avoid it depends on the library you use to register the tool:

* With `FastMCP` or `MCPServer` from `mcp.server`, register it with `structured_output=False`.
* With `FastMCP` from `fastmcp`, register it with `output_schema=None` and return a string.
* With the MCP TypeScript SDK, register it without `outputSchema`.

Two of these share the name `FastMCP`, so look at your import before picking a setting. The result should be a single text block holding the allow or deny JSON.